# Design note: what limits Claude's reach in Microsoft 365

Several separate limits determine what Claude can do through the Microsoft 365 connector, and different people hold them.

**The user's own account.** Every operation is delegated, meaning that Claude acts for the user who signed in. It can read or change only what that user's Microsoft 365 account is already able to read or change. Connecting Claude adds no rights beyond those.

**Write actions for the organization.** For work or school accounts, operations that change something are available only when write actions are on. Outlook shows the difference clearly. Without write actions, Claude searches email threads and the Archive folder and finds meeting times. With them, it can also:

* send mail and move messages to Deleted Items
* manage drafts, categories, mail filters, and automatic replies
* create, update, and delete calendar events, and send invitations to attendees

Teams follows the same pattern: Claude reads channel and chat discussions either way, and it sends chat and channel messages only with write actions on.

**Sensitivity labels.** An organization with work or school accounts can block files and email by their sensitivity label.

**A fixed limit in Teams.** Claude can't change Teams settings or permissions.

**The user's tool choices.** A person who has connected Microsoft 365 can block individual tools. Someone who wants help only with documents, for instance, can block email search. The user can also disconnect the connector.

Disconnection has a caveat for personal Microsoft accounts, which Free, Pro, Max, and Ultra plans support. The permission granted to Claude remains active on the Microsoft side after disconnecting, and ending it takes a separate removal at `account.microsoft.com/privacy/app-access`.